A help-desk platform tags incoming tickets and suggests next steps. To keep bills down, its developer shortlisted only Claude Opus and Claude Sonnet models, turned up to think harder. She left Claude Fable 5.1 off the list, assuming it would cost too much per ticket.

The missing candidate is Claude Fable 5.1 at `low` effort. Effort is the setting that trades off intelligence, latency and cost, with levels `low`, `medium`, `high`, `xhigh` and `max`. At `low`, Claude Fable 5.1 is often competitive with Claude Opus and Claude Sonnet models on cost per task while scoring higher.

"Often" is not "always", so her own ticket evals decide. She adds a row for Claude Fable 5.1 at `low` and compares score and cost per task with the other rows. The same addition makes sense wherever a smaller model would otherwise run at a higher effort level.